`kms:Decrypt` on the key of a Claude Enterprise Frontier Safeguards (EFS) S3 bucket covers more than transcripts and review files, since the same KMS key encrypts retained data. Restrict readers through S3: in their own IAM policies, allow `s3:GetObject` under `transcripts/` and the review folders, allow `s3:ListBucket` with an `s3:prefix` condition for those folders, and grant nothing on other folders. Users who write responses additionally need `s3:PutObject` on `review-responses/*` and `kms:GenerateDataKey`. They should keep the bucket's default encryption, as Anthropic can't read a response encrypted under a different KMS key.